A ski resort runs its slope-conditions announcer next to a dozen unrelated apps on one Azure Kubernetes Service (AKS) cluster. The platform lead wants the Azure identity used for Claude calls tied to the announcer's service account in particular.

In Workload Identity Federation (WIF) with Entra Workload Identity, a federated credential on the user-assigned managed identity does this:

```bash
az identity federated-credential create \
  --resource-group <RESOURCE_GROUP> \
  --identity-name claude-inference-identity \
  --name claude-inference-aks \
  --issuer "$AKS_OIDC_ISSUER" \
  --subject system:serviceaccount:inference:claude-inference \
  --audience api://AzureADTokenExchange
```

`$AKS_OIDC_ISSUER` holds the cluster's OpenID Connect (OIDC) issuer URL, read with `az aks show --query oidcIssuerProfile.issuerUrl`. The credential trusts that issuer for the specific service account in `--subject`, written as namespace (`inference`) and then name (`claude-inference`). The `--audience` value is Microsoft Entra's fixed audience for incoming Kubernetes service account tokens, unrelated to the Claude API audience registration.